**Decision guide: summary index, vector index or a router?**

When you build question answering on LlamaIndex in Python with Claude, the kind of question determines the kind of index. The Claude Cookbook notebook "RouterQuery engine" (published March 1, 2024) offers both index types and a way to combine them.

**Users ask for summaries.** Choose `SummaryIndex`. The notebook turns it into a query engine, the object that accepts questions, with `response_mode="tree_summarize"` and `use_async=True`.

**Users ask about specific context.** Choose `VectorStoreIndex`. Its query engine needs no arguments in the notebook.

```python
from llama_index.core import SimpleDirectoryReader, SummaryIndex, VectorStoreIndex

documents = SimpleDirectoryReader("data/paul_graham").load_data()

summary_index = SummaryIndex.from_documents(documents)
summary_query_engine = summary_index.as_query_engine(
    response_mode="tree_summarize",
    use_async=True,
)

vector_index = VectorStoreIndex.from_documents(documents)
vector_query_engine = vector_index.as_query_engine()
```

**Users ask both kinds.** Build both indices from the same `documents`, wrap each engine as a tool, and put a `RouterQueryEngine` in front. The router directs every query to one of the available tools.

**Your content spans several documents.** `RouterQueryEngine` fits here too, because its tools may be built over different documents as well as over the same ones. This makes it an option for multi-document search.

The notebook's two test questions about a Paul Graham essay show how the split works out:

| Question | Routed to |
|---|---|
| "What is the summary of the document?" | Query engine 0, the summary tool |
| "What did Paul Graham do growing up?" | Query engine 1, the vector tool |

Whichever tool answers, the calling code stays the same. With the router stored as `query_engine`:

```python
response = query_engine.query("What is the summary of the document?")
print(response.response)
```